Two kinds of limit matter to a developer planning a week of coding with Claude in Apple's IDE: limits that reset on a five-hour period, and weekly usage limits. Chats with Claude add to the weekly total, and so does work done in Xcode 26. Because Claude's limits are shared across all platforms, Claude in Xcode has no exemption from the weekly count.